An expectation that different AI tools would develop rapidly and benefit different groups of employees, together with a wish to leave room for experimentation, led one company to offer staff several AI tools rather than commit to one vendor. That reasoning comes from Samantha Garrett, head of the internal AI Solutions team at Canva. In Anthropic's account of Canva's adoption of Claude, the multi-tool ecosystem is described as a deliberate decision.